**Q: Claude Desktop on third-party (3P) opens to a configuration error. Does that mean it never found our policy?**

No, it found it. A configuration error means that the app read the configuration but can't use it. One example is a required key for the chosen provider that is missing or invalid. Another is an `inferenceProvider` value the app doesn't recognize, set in a macOS configuration profile, in Windows policy under `HKLM`, or in the root-owned policy file on Linux.

An unread configuration shows the standard claude.ai sign-in screen instead, which is also what an unrecognized `inferenceProvider` value in the local configuration file or under `HKCU` produces. For the configuration error, check **Help → Troubleshooting** or the application log.